**Three edits to a three-turn conversation**

Consider a conversation with Claude Opus 5.6, a model with preserved thinking, that has messages 1 to 3, each followed by a thinking block. Adding message 4 leaves thinking 1, 2, and 3 valid. Rewriting message 2 spares thinking 1 but makes thinking 2 and 3 invalid. Altering `system` or `tools` makes all three invalid. In every version, the new thinking 4 is valid. This pattern, where only existing thinking after the edit is affected, comes from the Claude Platform prefix check.